The "Marker discipline" legend in the working chronology template of the chronology skill, part of Anthropic's claude-for-legal litigation-legal plugin, defines four inline markers:

```markdown
- `[VERIFY: factual assertion — date, attendees, content]` — not yet confirmed against the underlying doc
- `[UNCERTAIN: legal characterization — e.g., whether an event establishes a regulatory trigger]`
- `[CITE NEEDED: Bates / exhibit / depo page:line]`
- `[SME VERIFY: privilege status | borderline significance call]` — counsel judgment needed
```

Each one points to a different kind of open item: an unconfirmed fact, a legal characterization, a missing citation, or a decision that belongs to counsel.